Gabriela, an Owner of a Claude Enterprise organization at a construction group, wants to bring a regional office under the company login. She pastes the office's organization ID into the search box and gets nothing.

She is using the invite list in Merge Organizations on claude.ai, which adds organizations to a parent organization, the entity that stores single sign-on (SSO) settings. An organization can be missing from that list for three reasons. The list shows a limited number of results at a time, and search matches organization names, not organization IDs, so she should type a distinctive part of the name. If any member has an email address outside her parent's verified domains, the organization doesn't appear. It may also already belong to another parent organization, in which case support must detach it, which clears its domain verification and SSO/SCIM configuration.